Priya, a junior developer at a marketing agency, is writing a script to see what is attached to the team's spring campaign project in Claude. She is unsure what belongs in the middle of the URL and is about to type in the project's title.

The Claude Compliance API's List project attachments endpoint, `GET /v1/compliance/apps/projects/{project_id}/attachments`, identifies the project by its ID. The `project_id` path parameter is a string holding the project ID exactly as the list endpoint returns it, a value such as `claude_proj_abc123`. Priya should take the ID from that list response and place it in the path:

```bash
curl https://api.anthropic.com/v1/compliance/apps/projects/claude_proj_abc123/attachments \
    -H 'anthropic-version: 2026-10-21' \
    -H "Authorization: Bearer $ANTHROPIC_COMPLIANCE_API_KEY"
```